`workspace_policy_violation` is an error code of the Claude API's Workspaces endpoints, returned with HTTP status 400. It reports that the request breaks the organization's Workspace Policy. The error message states which rule of the policy was broken. An organization admin is able to see the policy, and to change it, in the Console. The accompanying `details` object has the type `WorkspacePolicyViolationErrorDetails`.

```
HTTP status 400
error_code: "workspace_policy_violation"
```